Suppose a model swap tops a team's list of expected Claude API savings, with prompt caching ranked below it. Caching is still applied first. A savings ranking answers two questions: which cost levers make the cut, and which deserve the eval budget. Sequence comes from the kind of lever. Quality-neutral changes, called free wins, go in before anything that trades capability for cost. Effort settings and budgets follow, and model choice comes after them. This free wins, then effort and budgets, then model sequence is the order for applying shortlisted levers.